Kenji joined an agent-building session with a Windows laptop while everyone around him used other systems. The facilitator's slide showed a command starting with a dot and a slash, and he began hunting through folders for individual scripts to launch instead.

He does not need to find separate scripts. In the Agent SDK Workshop (anthropics/agent-sdk-workshop), which teaches the Claude Agent SDK for Python, the `./workshop` command is the single entry point for everything: checking the setup, running the demo, listing and running the use-case exercises called breakouts, and clearing memory files. On Windows, the command is prefixed with `python`:

```bash
# Standard form
./workshop check

# Windows form
python workshop check
```

The same prefix applies to the other subcommands, so Kenji starts the guided demo with `python workshop demo`.